**Worked example: a pended request in the prior-auth-review-skill**

Suppose a reviewer at a health insurer uploads a prior authorization (PA) request and its clinical documents to Claude running the prior-auth-review-skill from Anthropic's anthropics/healthcare repository. The steps below show what the skill's instructions call for.

Claude starts Subskill 1, Intake & Assessment, by following `references/01-intake-assessment.md`. It collects the request information, then validates the provider's credentials and the codes. Every MCP or WebFetch lookup must be announced beforehand, with the connector and the data being queried, and summarized briefly afterward. For diagnosis codes, the reviewer would see messages in this form:

```
Validating diagnosis codes via ICD-10 MCP Connector...
ICD-10 MCP Connector completed successfully - [N] codes validated
```

The same pairing applies to NPI provider verification, CMS Coverage policy searches and CPT/HCPCS validation.

After searching coverage policies, Claude extracts clinical data from the documents. Imagine that extraction confidence comes out at 55%. Because that is below the skill's 60% threshold, Claude warns the reviewer with the score and the low-confidence areas, and offers three choices: continue, request additional documentation or abort. The reviewer chooses to continue.

Claude then assesses medical necessity against the policy criteria and generates a recommendation, which the skill defines as APPROVE, DENY or PEND. Assume it is PEND and the reviewer confirms it in Subskill 2, Decision & Notification. A pend calls for documentation requests and a submission deadline. Had the request been approved, the content would instead be an authorization number, validity dates and limitations; a denial would give specific reasons, policy references and appeal rights.